**Four scopes of the Form.io API in one reference**

Platform admin, project admin, runtime/end-user and PDF are the scopes across which the endpoints of the Form.io API Postman collection are spread. A single skill in the Form.io plugin on the Claude marketplace documents all of the collection's endpoints over those four scopes, acting as a comprehensive API reference. That skill is formio-api.